A portfolio manager received a finished multi-company comparison from Claude and realized on page three that she would have used a different method. The calculations were already done, and she had to request the whole thing again.

Complex financial analyses involve multiple steps, data sources and assumptions. For this kind of work, the fitting technique is to have Claude outline its approach before it runs anything. She asks for a plan, reads it, and only then tells Claude to proceed.

Seeing the plan first lets her catch potential issues before time goes into calculations. It also confirms that what she expects matches what Claude intends to do. The step is especially valuable for valuations, modeling and multi-company comparisons, because in those tasks the choice of methodology significantly affects the results.